Late fragments and duplicate announcements are two cases that preview code for Claude Managed Agents event deltas (beta) does not have to handle within a single connection. An `event_id` is announced by `event_start` no more than once there, and nothing for that ID follows the finished message. The client can therefore drop its accumulated preview and show the final content at the moment it sees a matching `id` on the buffered `agent.message`.